A salesperson who needs a client proposal with laid-out slides, charts of data and uniform typography can get one by describing the content and the desired design to Claude. The result is a whole deck rather than an outline. Time should be set aside for several rounds of revision, because the initial output from Claude is meant to be refined through feedback before anyone presents it.